`organization_id` is an optional string query parameter of Get Plugin Marketplace (`GET /v1/organizations/plugin_marketplaces/{marketplace_id}`) in the Claude API's beta Plugins API, which serves Claude Enterprise organizations only. With a `read:org_audit` or `read:compliance_org_data` key created for all of a parent organization's linked organizations, it names a child organization of that parent to read instead of the organization the key was created in. The value is either the organization's UUID or its ID prefixed `org_`. The `read:compliance_org_data` scope is accepted only while the Compliance API is enabled.